**Q: I'm the Owner, and I already canceled our Claude Team plan, but we still have a couple of weeks left. There are three of us right now and I'd like to bring in more people. Is the member list frozen?**

It isn't completely frozen. After canceling a Claude Team plan, an organization with fewer than five current members can still add members, up to a total of five, until the end of the billing cycle. Five is the number of members that the plan includes by default. With three people now, you can add two more. All other membership changes, such as adding a sixth person, require you to resubscribe. The team's access to Claude lasts until the current billing cycle ends.